**For a background job that errors out, which is better on the late result: `is_error: true` or `status: "failed"`?**

Pick whichever suits your code, since the Claude API gives them the same meaning: the call has ended with an error. They share a constraint as well. The `content` of the `tool_result` must be text, and it can't be empty, so always describe what went wrong.

What you can't do is combine them. A block may carry `status` or `is_error`, never both, regardless of the values. That rules out the matching pair (`failed` with `is_error: true`) and also `running` with `is_error: false`.

```json
{
  "type": "tool_result",
  "tool_use_id": "toolu_01",
  "content": "Job 12 stopped: the disk is full.",
  "status": "failed"
}
```